**`credential_read_only` on update or delete**

`credential_read_only` is what the Claude Tag API (beta, Claude Enterprise organizations only) returns, with status `400`, when a request tries to update or delete a Bundle credential that is read-only. Neither operation is possible through the API for such a credential. The change has to be made in claude.ai, as the message says:

```text
the credential is read-only; it is changed in claude.ai
```